# Troubleshooting: A Claude Code Script From April 2025 Fails on a Later Version

Scripts written against early 0.2 releases of Claude Code crossed several renames and two announced breaking changes before version 1.0.0. Run `claude --version` first, then match the symptom.

**The JSON parser no longer finds its fields.** Version 0.2.117 (May 17, 2025) made a breaking change to print mode: JSON output from `--print` began returning nested message objects. The stated reason was forwards-compatibility as new metadata fields were introduced. A parser built on the earlier shape needed updating. Print mode (`-p`) had been able to stream since version 0.2.66 (April 17, 2025), when it gained this option:

```bash
claude -p --output-format=stream-json
```

**The Bedrock ARN was written with `%2F`.** The second breaking change arrived in 0.2.125 (May 21, 2025). A Bedrock ARN (Amazon Resource Name) passed to `ANTHROPIC_MODEL` or `ANTHROPIC_SMALL_FAST_MODEL` was no longer supposed to contain an escaped slash. Replace `%2F` with `/`.

**`DEBUG=true` has no effect.** That setting was removed in 0.2.125. Its replacement for logging all requests was `ANTHROPIC_LOG=debug`. Separately, 0.2.117 had introduced a `--debug` mode, along with `settings.cleanupPeriodDays` and the `CLAUDE_CODE_API_KEY_HELPER_TTL_MS` environment variable.

**The script refers to `View` or `LSTool`.** Version 0.2.82 (April 25, 2025) renamed tools for consistency: `LSTool` became `LS`, `View` became `Read`, and others changed as well. The same release added support for `--disallowedTools`. Check the tool names in `.claude/settings.json` too, because shared project permission rules could be saved in that file from version 0.2.67 (April 17, 2025), eight days before the rename.